**Approving a plan before the agent acts**

Someone running the Claude Cookbook's chief of staff agent (Claude Agent SDK, Python) may want to review the intended steps before a report gets written. As published, the final demo offers no such approval step, because the line that enables it is a comment and the agent goes straight to work. Removing the comment marker makes the agent propose a plan and wait for approval first. This behavior is plan mode, selected by passing `permission_mode="plan"` to the example's `send_query()` function:

```python
from chief_of_staff_agent.agent import send_query

result, messages = await send_query(
    "/budget-impact hiring 3 senior engineers.",
    permission_mode="plan",
    output_style="executive",
)
```